`subscription_type` in the Claude Code Analytics API gives the subscription type reported with the usage: `enterprise`, `team`, or `null` if there is none. Its companion dimension `customer_type` describes the type of customer account and is either `api` or `subscription`. Whatever values these fields hold, records cover only usage authenticated against your Claude Console organization. A record for an API account without a subscription type contains:

```json
"customer_type": "api",
"subscription_type": null
```